**How to scale a Claude knowledge graph pipeline from six documents to thousands**

The Claude Cookbook's Python notebook builds its graph in memory from six Wikipedia summaries. It extracts entities and relations with `claude-haiku-5-5` and merges duplicate names with `claude-sonnet-5-5`. These steps adapt it to a production corpus.

1. **Keep Haiku on extraction and cache the fixed parts.** Its cost is low enough for a large corpus. When neither the instructions nor the extraction schema vary, prompt caching lowers the cost again: the system prompt and schema are cached, and full price applies to the document text alone.

2. **Batch the jobs that are not urgent.** The Message Batches API halves the price (50% off) for work that can take as long as 24 hours.

3. **Split candidates into blocks before resolution.** Ten thousand PERSON entities cannot be resolved in one prompt. Pre-group them by same last name, token overlap or embedding similarity, and have Claude decide only within each group. The existing resolution prompt runs as written on 50–100 candidates per block.

4. **Count edges and pick a store.** Up to a few hundred thousand edges, NetworkX is adequate. A larger graph belongs in Neo4j, Neptune or Postgres.

5. **If Postgres is the choice, create three tables.**

```
entities(id, name, type, summary)
relations(source_id, target_id, predicate)
aliases(entity_id, alias)
```

   Entities go in the first table, edges with their predicates in the second, and each entity's alternate names in the third.

6. **Leave the Claude calls alone during the storage move.** Switching stores replaces the persistence layer, and the code that extracts and resolves entities stays as it was.